Carla moved her team from a direct Amazon Bedrock setup to a gateway set with `ANTHROPIC_BASE_URL`. She copied over the environment variables that told Claude Code what each model could do, and now changing them does nothing. She has checked the spelling twice.

The spelling isn't the problem. The `ANTHROPIC_DEFAULT_*_MODEL_SUPPORTED_CAPABILITIES` variables declare model capabilities only in Claude Code's provider configurations:

- `CLAUDE_CODE_USE_BEDROCK`
- `CLAUDE_CODE_USE_VERTEX`
- `CLAUDE_CODE_USE_FOUNDRY`
- `CLAUDE_CODE_USE_MANTLE`

Her earlier setup used `CLAUDE_CODE_USE_BEDROCK`, so the variables applied there. Behind an `ANTHROPIC_BASE_URL` gateway they have no effect, because that isn't one of the four configurations. Carla can stop adjusting them for sessions that go through this gateway and keep them only for setups that still use one of the listed providers.